**Is there a faster way to get into Claude on my iPhone than hunting for the app icon?**

Yes. Claude for iOS can be added to three spots on iOS for quick access: the Lock Screen, the Control Center, and the Action button. All three options are available on iOS 18 and above, so check your iOS version before you go looking for them.

Each spot has its own setup. The Lock Screen option starts by tapping and holding the Lock Screen, the Control Center option starts by swiping down from the upper right side of the screen, and the Action button option is configured in the Settings app under "Action Button."